**Is there a Claude Code setting that decides whether our ZDR organization gets Claude Fable 5.2?**

Claude Code isn't what decides it. Claude Fable 5.2, Fable 5.1 and Fable 5 are Covered Models, and they require data retention by default. Whether an organization or workspace with Zero Data Retention (ZDR) may use any of these three models is governed by the Covered Models policies. For a ZDR organization on Claude for Enterprise, the place to look is therefore those policies. Where the organization can't use the models, the server rejects requests for them regardless of client configuration.